**PubMed connector for Claude**

The PubMed connector in Claude for Life Sciences provides access to millions of biomedical research articles and clinical studies. Claude can reach both abstracts and full papers through it. With that material, Claude can clarify experimental approaches, identify key findings, determine novelty and applicability, and surface specific papers for a researcher to explore more deeply.